**Q: A coworker and I both listed the sessions of the same paused agent, and her list is longer. Am I calling it wrong?**

Possibly not. On a self-hosted Claude Managed Agents server, only an administrator sees all of an agent's sessions, so a non-administrator's list can be shorter. Also compare your code with this Python SDK pattern, which includes archived sessions, prints the agent's pause status, and reads each session's status safely during a pause:

```python
client = Anthropic()

agent = client.beta.agents.retrieve("agent_local_011CYm1BLqPXpQRk5khsSXrs")
print(agent.to_dict().get("status"))

for session in client.beta.sessions.list(agent_id=agent.id, include_archived=True):
    print(session.id, session.environment_id, session.status)
```

Rerun it until the agent's `status.type` reads `paused`, typically within 30 seconds of the pause. For a complete inventory, have an administrator run it.